A woman who organizes a neighborhood reading circle wants to recommend a Quran study tool to its members. Several of them dislike signing up for new services, and she expects someone to ask whether the tool demands a registration before any studying can begin.

For the Quran.ai plugin in the Claude marketplace, the listing gives a direct answer: "Study works without an account." The statement is about study, so she can pass it on in those terms: members can study with Quran.ai without an account. The listing presents quran.ai as the official quran.com AI study companion from Quran Foundation (quran.org), for any question about the Quran, with responses grounded in verified Arabic text, translations and authentic tafsir, meaning commentary on the Quran.